`Anthropic::AWSClient` connects Ruby applications to Claude Platform on AWS and is in beta. It handles AWS Signature Version 4 (SigV4) signing, the region-based base URL and the `anthropic-workspace-id` header. Install it together with the AWS core gem:

```bash
gem install anthropic aws-sdk-core
```

One option name differs from Python's. To pass an AWS secret key in Ruby, use `aws_secret_access_key`, where the Python client uses `aws_secret_key`.